A junior developer inherits a scheduled review job and finds `denials=3` in its summary line, next to `subtype=success`. She assumes the permissions are broken and considers loosening them.

The job follows the Claude Cookbook recipe "Build a scheduled repository reviewer" for the Python Claude Agent SDK, where a non-zero denial count means that the read confinement is working. A `PreToolUse` hook, a function that runs before a tool call, keeps the agent's reads inside the repository:

```python
hooks={
    "PreToolUse": [
        HookMatcher(matcher="Read|Grep|Glob", hooks=[deny_reads_outside_repo(repo)])
    ]
},
```

`deny_reads_outside_repo` is the recipe's own hook. It denies root-anchored Read attempts such as `/app/config.py`, and the agent retries with in-repository paths. Whether a run shows any denials depends on which paths and patterns the agent tries first, so the count can differ between runs. She leaves the permissions as they are, keeping in mind that denials cost retries inside the turn budget.